A front-end developer is preparing a long application form so that support agents can follow along live in a customer's browser. She is going field by field and wondering whether to hide only a few inputs or most of them.

The partner-built Zoom plugin in anthropics/knowledge-work-plugins answers this in its customer support co-browsing guide under the name selective masking. For Zoom Cobrowse sessions, it recommends masking by default, unmasking only if needed, and using the `.pii-mask` class liberally. Masking hides a field's data from the agent, and any field with that class is masked. The guide's settings list the class as a selector:

```javascript
const settings = {
  piiMask: {
    maskType: "custom_input",
    maskCssSelectors: ".pii-mask, .sensitive, [data-private]",
    maskHTMLAttributes: "data-private=true"
  }
};
```

She therefore starts with fields hidden and removes the mask only where an agent needs to see the value.